**Practice set with answers: looking up files in the Claude Files API from TypeScript**

These exercises use the Claude Files API, which stores files under a file ID for reuse across Messages API calls. They assume `@anthropic-ai/sdk` 0.119.0 or later and this setup:

```typescript
import Anthropic from "@anthropic-ai/sdk";

const client = new Anthropic();
```

**Exercise 1.** A colleague uploaded `report.pdf` and lost its ID. Print the ID of every file with that name.

*Answer.* Walk through `client.files.list()` with `for await` and compare names. Every listed object carries `id`, `filename` and `size_bytes`, the last being the size in bytes, so the comparison needs no second call.

```typescript
for await (const f of client.files.list()) {
  if (f.filename === "report.pdf") {
    console.log(`${f.id}: ${f.filename} (${f.size_bytes} bytes)`);
  }
}
```

**Exercise 2.** Reverse the situation. A log shows the ID `file_011CNha8iCJcU1wXNR6q4V8w`, and the name and size are unknown.

*Answer.* With an ID in hand, ask for that one file's metadata through `retrieveMetadata()`:

```typescript
const meta = await client.files.retrieveMetadata("file_011CNha8iCJcU1wXNR6q4V8w");
console.log(meta.filename, meta.size_bytes);
```

**Exercise 3.** Inside the loop of Exercise 1, should a follow-up call to `client.files.delete` receive `f` or `f.id`?

*Answer.* It should receive `f.id`. The argument to `client.files.delete` is the file ID as a plain string, and the same holds for `client.files.retrieveMetadata` and `client.files.download`.

None of these exercises can run on Amazon Bedrock or Google Vertex AI, which don't have the Files API.